A teammate holding `roles/claude.user` on Claude Models on Google Cloud (Anthropic managed) does not have `usageAnalytics.list` or the `externalKeys.*` permissions. Those are checked on the Anthropic organization rather than on a workspace, and only one predefined IAM role includes them. It also keeps every permission of `roles/claude.user`, so nothing is lost by switching. The role to grant is `roles/claude.admin` (Claude Admin).